**Contents of the probe's `--json` report**

`--json` makes `drop_block_probe.py`, the probe that replays captured conversations against the first-party Claude API to test preserved thinking, produce output with no message content in it. What it does hold is request ids, statuses, entries, headers, digests, token counts and file names. The output is safe to share on one condition: search it first for part of your API key or token.